Configuring and running cost basis calculation for a new entity comes fifth in the onboarding sequence of the TRES Finance plugin for Claude Code, right after reconciliation. A strategy is selected if one is needed, the calculation is triggered, and results for each asset appear together with any financial issues. Reevaluations, spec-ID rules and related operations are handled where the situation calls for them. The orchestrating `tres-onboarding` skill assigns all of this to its sub-skill `tres-cost-basis`.